**I'm new to prompting. My instructions to Claude seem clear to me, so what would I gain by pasting in sample inputs and outputs?**

The main gain is that your instructions are less likely to be misread. A reference answer in the Claude Cookbook's retrieval augmented generation (RAG) guide, published July 2, 2024, gives this as a key benefit of including examples in a prompt: they reduce misinterpretation of instructions, which leads to more accurate outputs from Claude.

In the guide's recorded evaluation, where Claude 3 Haiku generated answers and Claude 3.5 Sonnet judged them, an answer that made this point was marked correct. It also mentioned better consistency and handling of complex tasks, which the judge treated as extra elaboration on the core benefit.